**The three `create` calls behind an Outcomes session (Python)**

`client.beta.environments.create`, `client.beta.agents.create` and `client.beta.sessions.create` are the three Python SDK calls with which the Claude Cookbook Outcomes guide (May 3, 2026) set up a Claude Managed Agents (beta) session. The first makes an environment, the second defines the writer agent, and the third opens a session that references both. `MODEL` defaulted to `claude-sonnet-5-5`; the system prompt and tools are elided here.

```python
BETAS = ["managed-agents-2026-04-01"]

env = client.beta.environments.create(
    name="research-brief",
    config={"type": "anthropic_cloud", "networking": {"type": "unrestricted"}},
)
writer = client.beta.agents.create(
    name="Research Analyst",
    model=MODEL,
    system=...,
    tools=[...],
    betas=BETAS,
)
session = client.beta.sessions.create(
    agent={"type": "agent", "id": writer.id, "version": writer.version},
    environment_id=env.id,
    title="Brief: EV fast-charging unit economics",
    betas=BETAS,
)
```